**A cost dashboard that grows too fast**

Tomás built a tutoring bot and adds up the cost figure after every student message. His dashboard shows a three-turn conversation as $0.60, made of $0.10, $0.20 and $0.30, which looks too high.

He is summing running totals. In the Claude Agent SDK's streaming input mode, one `query()` call carries several user turns and each turn emits a result message. On each result, `total_cost_usd` and `modelUsage` (`model_usage` in Python) carry the running total for the whole call so far, plus any spend restored when the call resumed a session.

Because his app never sends `/clear`, `/reset`, or `/new`, Tomás should read only the latest result, which gives $0.30 for the call. That figure is a client-side estimate for development insight and approximate budgeting, and it is not authoritative billing data.